Waiting for a Claude API Message Batch in Ruby is done by polling: ask for the batch's current state, pause for 60 seconds if it hasn't ended, and ask again. The loop stops once `processing_status` is the Symbol `:ended`. Each fresh state comes from the Ruby SDK's `client.messages.batches.retrieve`, given the batch ID.

```ruby
until client.messages.batches.retrieve(batch.id).processing_status == :ended
  sleep 60
end
```